**I assume Anthropic's "Claude for Legal teams" webinar is just people talking, with no actual product shown. Right?**

That assumption is mistaken. Anthropic lists a hands-on demo among the things viewers get from the on-demand "Claude for Legal teams" webinar. In it, Claude Cowork works through real legal documents. The demo spans four kinds of task: redlining, which means marking up proposed edits to a document; extraction, or pulling information out of a document; comparison; and drafting. So the session does put Cowork in front of you doing legal document work, as part of a broader look at how in-house teams and firms use it.